Fallback for Claude API refusals, which resends a request to another model after a safety classifier declines it, should be set on the request itself. The alternative is to depend on a shared flag or a cached setting, and either one can drift. When that happens a request is left uncovered, and no error is raised to signal that fallback was missing.